Workday Developer Agent for Claude is a plugin listed in the Claude plugin marketplace. It lets developers use Workday Developer Agent, Workday's agent for developing Workday Extend apps, from the Claude Code CLI. The listing summarizes the plugin in one line: "Use Workday Developer Agent to build Workday Extend apps from the Claude Code CLI." The plugin is installed in Claude Code and works with Extend projects open in VS Code or Cursor.